Completion is the MCP feature that offers autocomplete for the arguments of registered prompts or resource templates. In TypeScript, an argument in the `argsSchema` of `registerPrompt` is wrapped in `completable`, together with an async function that takes the partial text and returns matching values:

```typescript
server.registerPrompt("query", {
  argsSchema: {
    table: completable(z.string(), async (partial) => tables.filter(t => t.startsWith(partial))),
  },
}, ...);
```

The `build-mcp-server` skill's server-capabilities reference rates the feature low priority unless the prompts have many valid values.